A video game studio on Kubernetes wants its bug-triage agent to accept screenshots. An AWS bucket for build logs already exists, with a rule that archives old objects, and the infrastructure engineer considers adding the screenshots to it.

That bucket doesn't qualify. To turn on the Files API (in preview) for self-hosted Claude Managed Agents on Kubernetes, you supply a bucket as the file store, the place that holds file contents, and it must meet these conditions:

- It is private.
- It holds nothing else.
- It has no rules that delete, archive, or lock objects.
- On AWS, it is created in the same account as your server's identity.

The log bucket breaks the second and third conditions. The engineer creates a new private bucket for the server alone, in the account of the server's identity, and attaches no such rules.